Final sync, on a self-hosted Claude Managed Agents worker (beta), is the closing memory step before the worker removes the store directories it created. Either of two events starts it: the session ends, or the session has been idle for the worker's idle limit. That limit defaults to 60 seconds and is adjustable. The final sync itself gets up to 60 seconds to run, and whatever the agent changed that hasn't been uploaded to the memory store by then is lost.